An insurance analyst named Graham helped document the business rules of an old quoting engine. Now that it has been rewritten, he asks which of those rules the new tests actually mention.

For a rewrite or a reimagine (a rebuild as new services), the `modernize-verify` command of Claude Code's code-modernization plugin runs a tracing script to see which rules the tests name:

```
python3 "${CLAUDE_PLUGIN_ROOT}/scripts/trace_rules.py" $system --module <module>
```

At this point no tests have run yet, so a rule that a test names reads "named, not run". Once the suites have been run again from clean, the command adds the results:

```
python3 "${CLAUDE_PLUGIN_ROOT}/scripts/trace_rules.py" $system --module <module> --results <the module's result folder>
```

Claude reads the output to learn where the gaps are, and the command tells it not to fix them during verification.